**Onboarding letter: how our service moves files through Claude Managed Agents**

Welcome to the team. Our TypeScript backend runs agents on Claude Managed Agents (beta) in a cloud environment, and much of the code you will touch deals with files. The Files API acts as a bridge in both directions. Reference data goes in as file resources under `/mnt/session/uploads/`, and the artifacts an agent produces come out of `/mnt/session/outputs/`.

Sending data in always takes two calls. We upload the file, then list its ID among the session's resources at creation:

```ts
const file = await client.beta.files.upload({
  file: fs.createReadStream("data.csv"),
});

const session = await client.beta.sessions.create({
  agent: agent.id,
  environment_id: envId,
  resources: [
    { type: "file", file_id: file.id, mount_path: "/data.csv" }
  ],
});
```

You will see some modules upload and download with `client.files` and others with `client.beta.files`. Both namespaces handle those two operations, so neither style is a bug.

The exception is listing one session's files with the `scope_id` filter. That filter requires the `managed-agents-2026-04-01` header, and the call sits in the `beta` namespace only so that the header can be supplied. Please remember that `client.beta.files` does not attach it for you; the list call needs `betas: ["managed-agents-2026-04-01"]` written out. Our shell scripts that speak raw HTTP send `anthropic-beta: managed-agents-2026-04-01` instead. For a quick look from a terminal, the `ant` CLI equivalent is `ant beta:files list --scope-id <session_id> --beta managed-agents-2026-04-01`.